Marco maintains a repository of about 900 files that changes daily, and his team's reviews vary with whoever happens to be free. He would like steady quality checks that don't stop his own work. The claude-automation-recommender skill in Anthropic's claude-code-setup plugin has a template for this: code-reviewer, a subagent (a specialized Claude instance with its own context window and tools) for automated code quality checks on large codebases. The skill recommends it when a codebase has more than 500 files, when code changes frequently, or when a team wants consistent review. Marco's project meets all three. The template's stated value is running code review in parallel while the developer continues working. It uses the sonnet model, chosen for balanced quality and speed, with the tools Read, Grep, Glob and Bash.